"Can you promise me that my claim will be paid?" is a request an insurance chatbot may have no authority to grant. Anthropic's Python support example for the Claude API instructs its assistant to stick to informing and guiding customers: "You only provide information and guidance." The sentence before that one in the prompt bars unauthorized promises and agreements. Together the two sentences form rule 4 of the `ADDITIONAL_GUARDRAILS` string, the example's list of conduct rules.